**Q: Am I right that a shared group budget on the Claude apps gateway doesn't replace individual spend limits, and that both are in place together?**

A: That's right. Claude Code 2.1.316 added pooled group budgets to the Claude apps gateway. A pooled budget is one monthly budget that a group's members share, and it sits on top of each member's own limit rather than taking its place. You set it with `pooled_budget` on the spend limits admin API.